Arjun is testing the sign-in flow of his OAuth-protected MCP server. Before each run he manually clears what the MCP Inspector saved, so that he gets the authorization step again.

`MCP_INSPECTOR_PERSIST_TOKENS` removes that chore by controlling which acquired OAuth tokens the MCP Inspector persists. It has three values. `all`, the default, persists every acquired token. `access` persists tokens but no refresh tokens. `none` persists no tokens, so each run has to re-authorize, which is the behavior Arjun wants:

```bash
MCP_INSPECTOR_PERSIST_TOKENS=none mcp-inspector --tui
```

The setting does not cover client secrets. Those are always persisted, whichever value he picks, so `none` does not mean that nothing is saved. The web, CLI, TUI and `mcpdo` clients all read the variable.